Changing or upgrading the Claude model behind an application is decided through a sequence of four steps:

1. Create benchmark tests specific to the use case.
2. Test with the application's actual prompts and data.
3. Compare performance across models.
4. Weigh performance and cost tradeoffs.

The four do not carry equal weight. Step 1, which produces the evaluation set, is the most important step in the process.